Knowing which layer broke tells you which log to read. A request through an MCP tunnel, a Claude Platform feature in research preview, can fail in three places, diagnosed in order. A tunnel that can't connect to the tunnel edge sends you to the cloudflared logs. A certificate refused by Anthropic during inner TLS is logged by the proxy as `tls handshake failed`. An upstream address beyond the allowed ranges is also logged by the proxy, as `IP validation failed`.